Two needs drive the third document request in the setup interview of Anthropic's legal-clinic plugin for law school clinics. One is a model of a well-documented case as that clinic keeps it, which a scrubbed example case file provides when the professor has one. The other is the set of fields specific to each practice area, on which `/client-intake` is built. That second need is met by the clinic's intake form, and a clinic with one form for immigration and another for housing should hand over every version, as the `cold-start-interview` skill in anthropics/claude-for-legal instructs.